**Python, self-hosted Managed Agents worker. MCP client has no timeout. What finally ends a call when the wrapped server hangs?**

The worker's tool call limit ends it, after 325 seconds. With the Python SDK's self-hosted worker for Claude Managed Agents (a beta feature), that limit is the backstop: the fallback that turns a hung call to a wrapped MCP server into an error tool result when the MCP client sets no timeout of its own. Nothing converts the call to an error earlier, so plan for 5 minutes and 25 seconds per hang.

Setting a timeout on the MCP client spares you that wait. The Go SDK has the same 325-second backstop, while the TypeScript SDK's backstop fires after about a minute.